An analyst has produced 30 charts, yet the quality check tells him the batch failed. He wants to know what a pass actually takes. The `verify_charts()` function in Task 4 of the initiating-coverage skill, in Anthropic's financial-services repository, passes only when two conditions hold together: all four mandatory charts (03, 04, 28 and 32) are present, and the total chart count is between 25 and 35.

```python
if all_mandatory_present and 25 <= len(chart_files) <= 35:
    print("✓ VERIFICATION PASSED - Ready for Task 5")
else:
    print("✗ VERIFICATION FAILED - Review missing charts")
```

His count of 30 is within range, so the failure means a mandatory file was not found under its expected name. The mandatory section of the output marks it with "✗ MISSING".